**Q: The hooks from anthropics/cwc-long-running-agents are installed. How do I keep Claude Code going across many sessions while nobody is at the keyboard?**

For unattended multi-session runs, the README of the anthropics/cwc-long-running-agents config recommends pairing it with one of two options. One is the `ralph-loop` plugin, which lives under `plugins/ralph-loop` in the anthropics/claude-plugins-official repository. The other is a wrapper script that calls this command in a loop:

```bash
claude -p "continue from PROGRESS.md"
```

The `-p` flag runs Claude Code headless, and the prompt points the agent to `PROGRESS.md`. The config's `.claude/CLAUDE.md` includes a progress-file convention, and its `commit-on-stop.sh` hook commits at the end of every session.